**Automatic prompt caching in the Claude Agent SDK**

Prompt caching in the Claude Agent SDK covers the system prompt and the tool schemas. Both are cached automatically after the first call, and no configuration is needed. Subsequent calls that begin with the same prefix pay a reduced input token cost for that cached prefix; the reduction depends on the prefix being the same as before.